**Reviewing a dependency decision from January 2025: the notes reject Anthropic's Java SDK as "alpha only." Was that accurate then?**

For most of that month, yes. Anthropic released its official Java SDK in alpha on December 17, 2024, and moved it from alpha to beta on January 31, 2025. A note written earlier in January 2025 described it correctly, but the label expired on the last day of the month. The SDK later moved from beta to its first stable release on March 31, 2025, so the reason for rejecting it no longer applies. The repository is github.com/anthropics/anthropic-sdk-java.